**Finding companies by describing criteria**

To locate companies that meet specific criteria, a Claude user can state those criteria in natural language. That capability is offered by a Claude marketplace listing whose tools include `search_companies_natural_language`, alongside `typeahead_company_name`. Both tools belong to Harmonic, the listing at claude.com/marketplace/plugins/harmonic, which works from Harmonic's proprietary data on companies and the people behind them.